**Q: Gateway returns 503 during a scheduled run in Claude Desktop on 3P. Does it retry?**

Yes, if the failure comes before Claude starts to respond. When your inference provider or gateway doesn't answer, or returns a server error such as 500, 503, or 529, Claude Desktop on third-party (3P) starts the scheduled task's run again up to eight times over three to four hours. The retries stop at the task's next scheduled time. The user is notified of the first failure and of the final outcome.

Two cases get no retry: a 401 or 403 response, and any failure after Claude has started to respond. If the device has no network connection at all, the run waits.